A stop reason of `schema_enforcement_failed` tells Claude API code that the output didn't match the schema it supplied. Anthropic announced this new value on December 21, 2026. It can occur, in rare cases, on models later than Claude 5.5 when a response uses structured outputs or strict tool calls. Before switching to such a model, developers were told to handle this stop reason in their code and to update their SDK.